Placing a sample value beside `anyOf`, as below, brings a 400 error from Claude structured outputs:

```json
{
  "anyOf": [{ "type": "string" }, { "type": "null" }],
  "example": "blue"
}
```

The rejection happens in just three positions: on an object, beside `anyOf`, or beside `$ref`. In other positions the keyword passes but goes unenforced. This position-dependent group consists of `example` plus seven Pydantic keywords: `decimal_places`, `max_digits`, `multiple_of`, `lt`, `le`, `gt`, and `ge`. Claude 5.5 and earlier models differ on some schema rules.